# One icon or one per app? A decision guide for MCP Apps in Claude

An MCP server can offer several MCP Apps, which are interactive interfaces inside Claude conversations. Claude can show an icon that you declare in place of the connector's icon or the listing's logo. It can appear in the title bar of the side panel and of full screen, and on the view's tab where the panel presents views as tabs. For an app with an entry point, it can also appear on the app's tile on the **Artifacts** page. Not every organization or conversation has declared icons.

**All apps can share one icon.** Put it in the `icons` list of the server's `serverInfo`.

**Each app needs its own icon.** Add an `icons` list to the tool that opens the app, so that it appears in your server's `tools/list` result. Claude uses the tool's icon before the server's. How you send that list depends on your version of the MCP TypeScript SDK:

| SDK | Tool icons |
| :- | :- |
| Version 1, `@modelcontextprotocol/sdk` (used by the MCP Apps quickstart) | Not sent through `registerTool` or `registerAppTool`. Answer `tools/list` yourself, or settle for one icon in `serverInfo`. |
| Version 2, `@modelcontextprotocol/server` | Sent through `registerTool`, and through `registerAppTool` in JavaScript. |

A team with a board app and a calendar app on version 1 therefore has three choices: a shared `serverInfo` icon, its own `tools/list` response, or a move to version 2.

List your server's tools afterward to confirm that the field is present, because Claude gives no warning. When no declared icon meets the requirements, it shows the listing's logo or the connector's icon without an error. An icon that qualifies and still doesn't appear may mean that your organization lacks access or that the conversation doesn't offer it.